**I thought the Claude SDK thread helper drops everything after a refusal, but a message I queued earlier was sent again on the next turn. Why?**

The helper for message threads (beta on the Claude API) takes back only the messages passed to the call that ended in `stop_reason: "refusal"`. Staged messages survive. These are the ones you supplied when creating the helper or added without sending through `thread.append(...)`, spelled `thread.Append(...)` in C# and Go and `$thread->append(...)` in PHP. They go out in the new create request on your next turn, together with the conversation from before the refused turn.

What to do depends on the cause. Normally, send a rephrased message. If a staged message triggered the refusal, take the helper's params (`thread.params` in Python, the fields and conversation for starting a thread), remove that message, and start a new thread from them.